A frontend developer wants users to watch an agent's activity appear in the browser as it happens, and he is looking for a worked example. The Deal Desk `solution/` app, workshop sample code in Anthropic's anthropics/cwc-workshops repository, has a UI that streams every event from Claude Managed Agents sessions, and two files carry that work.

The route `app/api/stream/[id]/route.ts` combines two calls, `sessions.events.list` and `events.stream`, and delivers the result to the UI as server-sent events (SSE). The helper `lib/sse.ts` supplies three pieces: the SSE encoder, deduplication, and the error-event bridge.

He reads the route to see how the two API calls are combined, then `lib/sse.ts` for encoding, duplicates and errors. In `starter/` the route handlers are stubbed with TODOs, while the lib code is identical to the solution's.